Novelists using Tomasz's co-writing app complain about one moment: deep into a draft, the app freezes while it summarizes the conversation to make room. His code waits until the history is full and only then asks Claude for a summary.

Instant compaction, from the Claude Cookbook recipe "Session memory compaction" (Anthropic Python SDK, `claude-sonnet-4-6`), moves that work earlier. Compaction means replacing old messages with a summary called session memory. In `InstantCompactingChatSession`, `chat()` checks after every assistant reply whether to create or refresh that summary, and starts the job in the background before compaction is needed:

```python
background_status = None
if self._should_init_memory() or self._should_update_memory():
    self._trigger_background_update()
    background_status = "initializing" if self.session_memory is None else "updating"
return assistant_message, response.usage, background_status
```

The method returns three values: the assistant message, the usage object, and a status of `"initializing"`, `"updating"` or `None`. When the hard limit arrives, the summary is normally ready and is swapped in.